Two conditions decide whether an organization can tag chats, Claude Code sessions, and Cowork tasks with cost codes: it must be on Claude Enterprise, and it must be eligible for the beta. Anthropic stated this availability on December 11, 2026, when it announced the feature, which is called tags on chats and sessions and lets admins see spend by tag.